Marisol, an advisor, has a client meeting tomorrow and asks for a brief. One of the background lookups hangs and another is turned away. She worries she will get a document with holes and a note to try again later.

Anthropic's estate-and-tax-brief skill, part of Claude for Financial Advisors, instructs Claude to finish every read in the same turn. If a read's dispatch to a subagent errors, is refused because the concurrent-subagent limit is reached, returns `CANNOT CALL`, or hasn't come back when the turn would end, Claude does that read inline itself, with the same system, tools, schema and window. It does not dispatch it again. The result enters the brief exactly as a returned block would. The skill's rule: a slower brief is the fallback, a half-built one never is. An `IDENTITY MISMATCH`, or an undispatched read waiting for the advisor to name the book of record, doesn't count as outstanding.